# Decision Guide: Which Anthropic Feature Answers Which Question

Anthropic's changelog entry of August 11, 2026 describes three Compliance API operations for Cowork and Claude Code sessions that run on users' own machines, plus one response header on the Claude API. Each answers a different question.

| Question | What to use |
|---|---|
| Which sessions exist across the organization? | The Compliance API's session listing |
| What are the details about one session? | A fetch of that session's metadata through the Compliance API |
| What does one session's transcript contain? | A pull of that transcript through the Compliance API |
| Which workspace did a Claude API request resolve to? | The `anthropic-workspace-id` header on the response |

**Before relying on the first three rows**

1. Check the account type. Session transcripts from users' machines are offered to Enterprise organizations.
2. Note the release stage. As of the August 11, 2026 entry, the capability is in beta.
3. Use the organization's existing Compliance Access Key, which covers listing, metadata and transcripts alike.
4. Allow for gaps. Anthropic says that compliance teams can bring these Cowork and Claude Code sessions into their audit process, but it adds "with some exceptions."

**On the fourth row**

The header is a different matter from the session operations, and Anthropic introduces it with the word "Separately." It arrives on Claude API responses, and its value names the workspace to which the request resolved. A question about a request's workspace is therefore answered by reading the response, while a question about a local session goes to the Compliance API.